`env -u ANTHROPIC_BASE_URL` is the prefix for each Terraform command that uses an organization-level Claude API credential while `ANTHROPIC_BASE_URL` names a proxy or gateway. It removes the variable for that command. Without the prefix, Anthropic's Terraform provider (`anthropics/anthropic`, beta) can send the admin token, such as one from an `org:admin` login, to the proxy or gateway.

```sh
env -u ANTHROPIC_BASE_URL terraform plan
env -u ANTHROPIC_BASE_URL terraform apply
```